A portfolio manager worries that a report on a crowded indication will either run on for pages or quietly omit rivals to stay short. The synthesis phase of the asset-comps workflow, in the anthropics/life-sciences GitHub repository, sets a length guide with a firm limit on how it may be met.

Claude is told to keep the competitive map under about 3,500 words, not counting the Sources list. That figure is a guide, and dropping a competitor or a cited figure to reach it is not allowed. Words are saved in three ways instead. Paragraphs don't repeat what a table already shows. Programs ranked at Level 3 or 4 in the workflow's competitor levels, and minor standard-of-care drugs, are held to their one bullet or row. Background that the reader already knows is left out. The manager gets every competitor, with trimming done on repetition and background.